Searching a session's event stream for the question an agent put to its advisor model finds no outgoing message in Claude Managed Agents (beta; advisors are absent on Amazon Bedrock). The agent never authored one, because the platform builds the input for each consultation. The advice, however, is visible from the other side. Among the events listed for the advisor thread itself, it appears under the very type that the session stream lacks for consultations, `agent.thread_message_sent`.